An internal dashboard at a game studio already displays an agent's activity as it drafts patch notes. Now the drafts are checked against written criteria, and the developer is hunting for a second feed that reports the checking.

The existing feed already carries it. With outcomes in Claude Managed Agents (beta), a separate grader scores the agent's work against a rubric, and its progress arrives on the standard session event stream, read through `sessions.events.stream` or `sessions.events.list`. Outcomes add three event types there, alongside the usual `agent.*` and `session.*` events:

- `span.outcome_evaluation_start`: the grader began scoring an iteration.
- `span.outcome_evaluation_ongoing`: a heartbeat while the grader runs.
- `span.outcome_evaluation_end`: the grader finished one iteration.

The studio's existing event handler needs only three more cases, one for each of these types, to show grading next to the agent's drafting.